**Why the third try keeps beating the first**

Each test case for a documentation-updating agent on the Claude API runs three times in the same repository checkout. The third repetition nearly always scores best. Transcripts show the agent reading the git log and finding commits from its earlier attempts.

Every `(case, rep)`, meaning each repetition of each test case, needs its own fresh environment. Nothing may remain from a previous trial: no files, database rows, git history, environment variables or cached results. Shared state harms an eval in three ways. An agent can read hints left by an earlier run, as happened here. One case's side effects can leak into another case's score. Results also come to depend on the order in which trials run.

For this agent, that means a clean checkout per trial, with earlier commits absent rather than merely reverted.